**"Observe first, then act"**

"Observe first, then act" is the working pattern that appears consistently in both Claude Code and Computer Use. Under this pattern, the agent uses its tools to gather information about the environment before it modifies anything. In Claude Code that means reading existing files to understand a codebase, and in Computer Use it means viewing the interface through screenshots.